**Q: Our code only ever appends messages, so ongoing chats should survive the upgrade to Claude Opus 5.6 untouched, right?**

Not necessarily, because the upgrade work can be the edit. On Claude Opus 5.6, a prefix check verifies that the `system` prompt, `tools`, and messages before each returned thinking block are unchanged. The migration may call for a change to one of those, such as a new tool definition, and a running conversation that receives it can fail the check. A conversation might also contain an edit already. Where the check would fail, either finish the conversation on your current model without the migration changes, or have the API drop the failing blocks with `"prefix_mismatch_behavior": "drop_block"` (header `anthropic-beta: thinking-binding-controls-2026-08-01`). That setting is a stopgap that can raise output tokens.